**Finding the anthropic-sdk-java versions for searching the web and running code**

Web search for the Claude API reached Java while the SDK was still on its 1.x line: the date was 2025-05-07 and the version was 1.4.0. Support for the August 2025 code execution tool came almost four months afterward, on 2025-09-02, in version 2.6.0 of Anthropic's Java SDK. The identifier of that tool is `code-execution-2025-08-26`.